A maintenance technician is chasing a breakdown on a press and expects Claude to pull work orders straight from the maintenance system, which the plant set up with a direct connection. Today that connection isn't working.

The Claude for Manufacturing plugin treats this differently from a system the plant keeps on exports. When the plant profile, written at onboarding, lists a system as `live` and it turns out not to be live in the current session, the shared reply rules tell Claude to say it is not live right now. Claude then gives that system's setup row from `../skills/custom-connector/reference/known-systems.md`, word for word. The technician learns that the connection is down in this session and gets the setup row exactly as written.